An administrator may want Claude Desktop SSH remote sessions to keep the MCP servers and skills of plugins copied from the device while none of those plugins' hooks run on the host. That outcome is available with a side effect, which is that users also lose hooks they configured on the host (alert hooks, for example) and the hooks of plugins they installed on it. To get it, set either `disableAllHooks` or `allowManagedHooksOnly` to `true` in that host's own Claude Code managed settings.